**Design instructions in a Claude flowchart prompt**

A process-flowchart prompt to Claude can state both the diagram type and the design. The Claude Academy example names the type first, then the look and the interaction:

"Create a Sankey flow diagram with organic curved paths. Make it screenshot-worthy with professional, bold typography and a natural color palette. Enable interactive zoom and pan with smooth Bezier curves. Apply Tufte-level information design."

A Sankey flow diagram uses flowing bands whose width shows volume.